An interior design planner skips its pre-send size check whenever a request includes any server tool, because an earlier attempt with web search failed. Some of its requests carry only the advisor tool, and those go out unmeasured too.

The blanket rule is broader than it needs to be. Claude's token counting endpoint, `messages/count_tokens`, supports client tools and the advisor tool. The advisor tool is the single server tool that it accepts, while the others, such as web search, web fetch, code execution and tool search, return an `invalid_request_error`.

A limit applies to the result. With the advisor tool in the request, the count covers the executor's first sampling call only, so the planner shouldn't treat it as the total for the whole run. For the tokens that a server-tool request used, the Messages API response provides its `usage` object.